To find where a task lives in the riv2025-long-horizon-coding-agent-demo, the archived AWS re:Invent 2025 coding agent, match it to a file. Heartbeat metrics for health monitoring come from `src/cloudwatch_metrics.py`. Commenting on issues, labelling them, uploading screenshots and creating or updating issues go through the GitHub API wrapper `src/github_integration.py`. Periodic commits and pushes to `agent-runtime` are in `src/git_operations.py`. The ECR, S3, CloudFront and IAM resources are defined by the CDK stack in `infrastructure/lib/claude-code-stack.ts`. Management commands such as `launch`, `reset`, `deploy-infra` and `show-config` are all targets in the `Makefile`.